# Decision guide: choosing an output format for Claude Code's `claude -p`

A non-interactive Claude Code run, started with `claude -p`, returns its response in the shape that `--output-format` selects. The flag has three values.

| Need | Choose |
|---|---|
| A plain answer | `text` (the default) |
| The answer plus session ID and metadata | `json` |
| Data that matches a schema | `json` with `--json-schema` |
| Real-time streaming | `stream-json` |

**Pick `text`** when plain output is enough. It applies if the flag is omitted.

**Pick `json`** when a script consumes the response. The text answer is in the `result` field:

```bash
claude -p "Summarize this project" --output-format json
```

This format also suits spend tracking without the usage dashboard, since the payload contains `total_cost_usd` and a cost breakdown per model. A run that continues a conversation with `--continue` or `--resume` reports the total for the whole conversation, including what earlier runs spent. Both figures are estimates made on the client and may not match the actual bill.

**Add `--json-schema`** to `json` when the output must follow a JSON Schema definition:

```bash
claude -p "Extract the main function names from auth.py" \
  --output-format json \
  --json-schema '{"type":"object","properties":{"functions":{"type":"array","items":{"type":"string"}}},"required":["functions"]}'
```

The data arrives in `structured_output`, next to request metadata such as session ID and usage. That field is absent if the run ends without valid structured output.

**Pick `stream-json`** for newline-delimited JSON delivered in real time. It also carries one useful warning. If the working directory of a `claude -p` or Agent SDK session is deleted mid-session, the session continues, and a turn that starts without the directory produces a warning message in this output. Shell commands fail until the directory exists again.